Signing a request with AWS Signature Version 4 in curl calls for a region and a service name in the `--aws-sigv4` option. When the request is a POST to the beta Create External Key endpoint, `/v1/organizations/external_keys`, on Claude Platform on AWS, the service name can be read off the start of the host:

```bash
curl https://aws-external-anthropic.$AWS_REGION.api.aws/v1/organizations/external_keys \
    --aws-sigv4 "aws:amz:$AWS_REGION:aws-external-anthropic"
```

This excerpt omits the credentials, headers and body. Hostname prefix and signing service are one and the same string, `aws-external-anthropic`.